Response format control for current Claude models, including Claude 4.6 and later models and Claude Haiku 4.5, rests on four particularly effective prompting techniques:

1. State what Claude should do instead of what it should not do.
2. Use XML format indicators, which are tags that Claude is asked to write its content inside.
3. Write the prompt in a style that matches the output you want.
4. Give detailed, explicit guidance when you have specific formatting preferences.

All four work through the wording and layout of the prompt.